When the application code itself chooses the moment to retrieve data from a Model Context Protocol (MCP) server, and also chooses what to do with it, the primitive involved is a resource. The fetched data usually ends up in one of two places, either in the app's UI or in a conversation as added context. Because the app makes both decisions, MCP resources are called app-controlled.